**The `tools` parameter of `client.messages.create`**

The `tools` parameter of `client.messages.create` in the Anthropic Python SDK takes a list of tool definitions and makes them available to Claude for that request. Each definition is a dictionary with `name`, `description` and `input_schema`. In the Claude Cookbook recipe "Using a calculator tool with Claude" (April 3, 2024), the list holds one `calculator` tool, and `MODEL_NAME` is `claude-opus-4-1`.

```python
message = client.messages.create(
    model=MODEL_NAME,
    max_tokens=4096,
    messages=[{"role": "user", "content": user_message}],
    tools=tools,
)
```